September 1, 2027 is the earliest date on which Anthropic may retire the model with the Claude API ID `claude-fable-5-1`. The commitment is worded as "not sooner than", so a team planning a migration can count on the model not being retired before then. The date falls one year after the model's release on September 1, 2026. The model in question is Claude Fable 5.1, whose status is listed as Active (legacy).